**Showing a user only what one agent session contains**

An application that displays the files belonging to a particular Managed Agents session needs a narrower result than a general Files API list. The filter is available under a Managed Agents beta header, so an SDK makes the request from its beta Files namespace and passes that beta, for example `client.Beta.Files` with `Betas` in Go or `client.beta().files()` with `.addBeta()` in Java. The parameter that does the narrowing is `scope_id`.